**Validating Agent Skill output without a script**

A skill author may have a written reference describing correct output but no program that tests it. The agent can still be made to verify what it produced: the skill's instructions tell it to check the work against that document before calling the work final. Used this way, the reference document acts as the validator in a validation loop, the Agent Skills pattern where the agent fixes issues and re-checks until validation passes.